**Q: What kinds of deltas show up inside content blocks when streaming from the Claude API, and which field do I read?**

A delta is an incremental update to a content block in a streamed response. The evaluation set of the Claude Cookbook guide on retrieval augmented generation (July 2, 2024) describes two types:

- **Text deltas** carry updates to text content, and the new text is in the `text` field.
- **Input JSON deltas** carry updates to JSON input, and the fragment is in the `partial_json` field.

So read `text` when the update is text and `partial_json` when it is JSON input. Both hold partial updates and not the finished content. This list of two types reflects the Claude API as described in July 2024.